**Q: Our backend is a mix of Go, Java and TypeScript services. What's the SDK client for Claude Platform on AWS called in each?**

The client is `AnthropicAWS`, it is in beta, and its name changes by language:

| SDK language | Client |
| --- | --- |
| TypeScript | `AnthropicAws` |
| Go | `anthropicaws.NewClient()` |
| Java | `AwsBackend` |
| C# | `AnthropicAwsClient` |
| PHP | `Anthropic\Aws\Client` |
| Ruby | `Anthropic::AWSClient` |
| Rust | `aws::Client` |

Capitalization varies (`AnthropicAws` in TypeScript, `AWSClient` in Ruby), so copy the names exactly. Amazon Bedrock has its own clients: `AnthropicBedrockMantle` for `bedrock-mantle`, and `AnthropicBedrock` or the Bedrock SDK for `bedrock-runtime`. Use the Bedrock clients for Bedrock and the ones in the table for Claude Platform on AWS.